`cocounsel-legal:deep-research`, the CoCounsel Legal plugin's skill for Westlaw Deep Research, refers users to the traditional search box on Westlaw for three kinds of request. One is retrieving the full text of a specific document. Another is summarizing what a specific statute, regulation, or treatise says on its own, as in "what does the California Evidence Code say about hearsay?" The third is a Terms and Connectors (boolean) search query.